**Previewing approval rules before enforcing them**

A team can see the outcome of its approval rules on pull requests without putting them in force. In that state, the check named **Claude Approvals** reports only what the rules would decide. Moving to real enforcement takes one edit to the policy file, `.claude/approvals.yml`: removing a single line, after which `enforce`, the default mode, applies. The line that keeps Claude Approvals in this preview state is:

```yaml
mode: observe
```